Suppose an agent in Claude Managed Agents is blocked from `www.example.com` yet can still fetch `example.com`. That follows from how matching works: an entry covers the listed host plus its subdomains, and `www.` is simply one subdomain. Listing `example.com` instead would cover the bare host, the `www.` form and `docs.example.com`. A narrower entry such as `docs.example.com` excludes both its parent and `api.example.com`. The same matching applies to `blocked_domains` and `allowed_domains` on `web_fetch` and `web_search`.